**Q: So for a widget tool in an MCP app, my handler just returns the HTML page as its result?**

No. Anthropic's `build-mcp-app` skill says the handler returns plain text or JSON, not the HTML. A widget-enabled tool has two separate registrations. The tool declares which UI to show through `_meta.ui.resourceUri`, and a separately registered resource serves the HTML.

When Claude calls the tool, the host sees `_meta.ui.resourceUri`, fetches that resource and renders it in an iframe. It then pipes the tool's return value into the iframe via the `ontoolresult` event. The handler in the skill's contact picker example ends like this:

```typescript
return { content: [{ type: "text", text: JSON.stringify(contacts) }] };
```